A `ToolUseBlock` in the response is the evidence that a tool was actually called, and it is the first of four checks that the e2e-tests README of the Claude Agent SDK for Python lists. The other three are that the tool inputs are correct, that the expected results come back, and that the permission system is enforced. All four are validated by each of the MCP (Model Context Protocol) calculator end-to-end tests, which the README places in `test_mcp_calculator.py`.